A name and a cloud configuration are the two values set when Java code creates an environment for Claude Managed Agents (beta). The name is a string such as `"my-dev-env"`, and the configuration is a `BetaCloudConfigParams` instance. Both go onto `EnvironmentCreateParams.builder()`, through `.name(...)` and `.config(...)` respectively, and the built result is passed to `client.beta().environments().create(...)` in the Anthropic Java SDK.

```java
var params = EnvironmentCreateParams.builder()
    .name("my-dev-env")
    .config(BetaCloudConfigParams.builder()
        .networking(BetaLimitedNetworkParams.builder()
            .allowPackageManagers(true)
            .allowMcpServers(true)
            .build())
        .build())
    .build();
var environment = client.beta().environments().create(params);
```